**Q: I need the filename and creator of a Claude project document through the compliance API, but I don't want the whole text sent back. Is there a lighter call?**

Yes. The Claude API has a compliance endpoint named Get project document metadata, at `GET /v1/compliance/apps/projects/documents/{document_id}/metadata`. It describes a single project document and leaves the content body out of the response entirely. You get descriptive fields such as the filename, the project the document belongs to, the creation timestamp, the size in bytes, an MD5 hash and the creator, but none of the document's text. The creator value can be null, for instance when that account has been deleted. If you later want the text, drop the `/metadata` suffix and call `GET /v1/compliance/apps/projects/documents/{document_id}`.